A billing assistant at a small family practice has a stack of visit notes and needs the diagnosis codes that go on each insurance claim. Anthropic's Claude for Healthcare plugin includes a skill for this job, `icd10-cm-skill`, kept at `plugins/healthcare/skills/icd10-cm/SKILL.md` in the GitHub repository anthropics/healthcare. It extracts billable ICD-10-CM diagnosis codes from a clinical note the way a professional coder builds the claim. Its description says to use it when users say "code this encounter", "assign ICD-10 codes", "what diagnosis codes apply" or "code this chart", or when turning clinical documentation into claim-ready diagnosis codes. The assistant can therefore provide a visit note and write "code this encounter". The plugin's bundled ICD-10 Codes connector supplies the lookup tools that the skill relies on.